**Our agent typed a search query into the wrong window after a click errored. Did Claude make a mistake, or did we?**

If your code ran the `type` call after the click failed, the executor is at fault. With `computer_toolset_20260801` on the Claude API, several `tool_use` blocks in one response form a batch, and later actions usually rely on earlier ones. A `type` call enters text into whatever the preceding click focused, so without that click the text can land somewhere unintended.

Run the blocks one after another in the order they appear in `content`, and stop at the first failure. Stopping execution doesn't excuse you from answering: each block you didn't run still needs its own `tool_result` in the next `user` message, marked `is_error: true`.